To give Claude one more tool in the sourcing channel, a recruiting platform's developer sent a request containing only the new tool's ID. The four tools already there disappeared.

Update Bundle Plugins in the Claude Tag API (beta, Claude Enterprise only) replaces a Bundle's plugin list; it doesn't append. A Bundle is the configuration attached to Slack channels or workspaces. Call Get Bundle Plugins first and send the full list (placeholders shown):

```json
{"plugin_ids": ["<existing-id-1>", "<existing-id-2>", "<existing-id-3>", "<existing-id-4>", "<new-id>"]}
```

A list of IDs becomes the new list, with repeats ignored and every omitted plugin removed. An empty list or `null` clears everything, while leaving the field out changes nothing. The body accepts `plugin_ids` alone, and any other field returns `400`. Take care with omissions, because a removed plugin can't always be added back.